**Two W3C propagators, one registration call**

*OpenTelemetry beginner here. I have a trace-context propagator and a baggage propagator, and I want the Anthropic TypeScript SDK to use both. How are they registered together?*

Bundle them in a `CompositePropagator`, which takes a `propagators` array, and hand that single object to `propagation.setGlobalPropagator`. The composite class is exported by `@opentelemetry/core`, the same package as the two W3C propagators.

```typescript
import { propagation } from "@opentelemetry/api";
import {
  CompositePropagator,
  W3CBaggagePropagator,
  W3CTraceContextPropagator,
} from "@opentelemetry/core";

propagation.setGlobalPropagator(
  new CompositePropagator({
    propagators: [new W3CTraceContextPropagator(), new W3CBaggagePropagator()],
  }),
);
```

The Anthropic SDK sends the `traceparent` and `baggage` headers with the propagator registered this way. `TracerProvider` from `@opentelemetry/sdk-trace` doesn't register one for you.